**Testing a forbidden scope, my server log shows no `invalid_scope`. Did the test fail?**

Not necessarily. Workload authorization grants (beta, self-hosted Claude Managed Agents) have two refusal tests, and you check both by finding the session IDs in your servers' logs:

- **Unknown agent:** an agent that the authorization server doesn't know, with the same MCP entry and vault, must log `cause` `grant_refused` and `answer` `invalid_grant`.
- **Forbidden scope:** the allowed agent, with a test vault whose credential adds only an existing scope that the agent can't have, must log `grant_refused` and `invalid_scope`.

The scope test has one other way to pass: the authorization server's administrator confirms that the token was issued without that scope. Lacking that confirmation, count it as failed.